**Q: Most of our investment documents are full of charts. Has a small team used Claude on that kind of material?**

BlueFlame did, for lean investment teams. According to Anthropic's November 3, 2025 article "Building AI agents for startups," BlueFlame used Claude's vision capabilities to process financial documents rich in charts and graphs, cutting analysis time from 4+ hours to minutes. The article said the platform supported an average of 30 client queries daily and automated the simultaneous comparison of hundreds of companies. Anthropic described the outcome as small teams performing institutional-scale analysis that previously required large technical departments.